**Two apps, two needs: same compaction for both?**

*App A should summarize only between task phases, when I say so. App B is a plain chat where I want context handled for me.*

They point to different kinds, both beta features of the Claude API that replace older turns with a server-written summary. App A fits compaction on demand. That kind is the choice when an application needs to control when compaction occurs, can't pause while a summary is written, or must keep recent turns along with their thinking. App B fits compaction at a token threshold, which is meant for letting the API manage context inside ordinary requests. If App B later can't tolerate a pause or must retain recent thinking, it meets the on-demand criteria. Anthropic's general advice is on-demand wherever it is available.